A market-intelligence startup runs a Claude agent that researches competitors and writes a brief. Analysts complain that it keeps searching long after it has enough material, and the bill grows with every extra turn.

Two prompt changes, made together, can make an agent on Claude Platform finish sooner and cost less. First, tell the agent that time matters. That statement can go in the first `user` message or in the system prompt. Second, show the agent the elapsed time on every request, so that each turn carries a current reading of how long the task has run.

The saving can come out of quality: in Anthropic's measurement of a single Claude Opus 5.5 agent at `medium` effort, the average score on DRACO research tasks fell 4.1 points. The startup should score briefs from its own tasks, with and without the changes, before adopting them.